Becoming "the place where people and agents meet to do work" is the ambition that Notion Product Manager Eric Liu set out for Notion. He voiced it while looking ahead from Notion's integration of Claude Managed Agents, Anthropic's suite of composable APIs for building and deploying cloud-hosted agents, which lets Notion users hand open-ended, complex tasks to Claude without leaving the workspace.